Neither an `sk-ant-admin...` key nor an `org:admin` access token is the right credential when your Claude organization runs on Claude Platform on AWS or Claude Models on Google Cloud (Anthropic managed). Authenticate with what the cloud platform provides, and point the request at that platform's base URL, choosing the organization-level one on Google Cloud. Those two changes are how Admin API calls are made on these clouds.